Callers need permission, and code needs the right SDK package, for a move from Claude Models on Google Cloud (Google managed) to Claude Models on Google Cloud (Anthropic managed). The package is the one that provides the Anthropic managed client. The closing checks run in order: a test request first, your own code second, and a look at rate limits ahead of shifting production traffic. Permission comes earlier, through an IAM grant: each calling identity receives `roles/claude.user`.